A learner with 4 hours to spend who would like a completion badge in AI collaboration can earn one on Claude Academy. The path is to finish the course first and then take its final assessment. The course in question, listed at 4 hours with 1 quiz, is "AI Fluency: Framework and foundations," which covers the 4D framework of Delegation, Description, Discernment, and Diligence.